Being enabled to run Claude's sessions in the cloud is a prerequisite for several Bundle changes in the Claude Tag API. Without it, an organization is refused when it adds a repository, plugin, credential or domain entry, and also when it updates a credential or domain entry. The Anthropic account team can say which changes the organization is allowed. The API is in beta for Claude Enterprise organizations only, and it labels this `403` refusal `remote_sessions_not_enabled`.